**Q: Two complaints about my CLI for Claude Managed Agents with async tools (Python): approval prompts print over each other, and the program hangs at exit when one is unanswered. Fixes?**

Use a lock for the first and daemon threads for the second. With async tools, several calls can wait for approval at once, so wrap your `approve()` function in a `threading.Lock` and the person sees one approval at a time. Start each approval thread with `daemon=True`, so an unanswered approval doesn't hold up program exit. Don't extend that flag to custom tools: leave their threads non-daemon, so a running tool finishes before the program exits. Here `confirm` asks and replies, and `run` executes a custom tool.

```python
approval_lock = threading.Lock()

# inside confirm(call)
with approval_lock:
    result = "allow" if approve(call) else "deny"

threading.Thread(target=confirm, args=(event,), daemon=True).start()  # approval
threading.Thread(target=run, args=(event,)).start()  # custom tool
```